A pottery studio's glaze assistant needs the kiln manufacturer's manual, a PDF, in later calls to Claude. The developer wants to send it from a Python script and then clear it off the laptop.

The Files API handles the first part. With `client` as the Python SDK client, `client.files.upload` takes the filename, the open file and its MIME type, and returns a file object:

```python
uploaded = client.files.upload(
    file=("document.pdf", open("/path/to/document.pdf", "rb"), "application/pdf"),
)
file_id = uploaded.id
print(file_id)
```

The object's `id` is the value that future API calls pass as `file_id` to refer to the manual.

Clearing the laptop is the risky step. An uploaded file comes back with `downloadable` set to `false`, and the Files API will not return its contents; downloads exist only for files that skills or the code execution tool created. The studio should hold on to its original PDF.